**Giving MCP tools to a cloud thread**

For a cloud thread in a Claude Code project to use tools from an MCP server, connect that server as a connector on your claude.ai account at claude.ai/customize/connectors. Adding a repository to the project brings its code and `CLAUDE.md`, but a cloud thread doesn't load servers listed in the repository's `.mcp.json`. This behavior belongs to Projects, a public beta on Pro, Max, Ultra, Team, and Enterprise plans.